**When does Claude's five-hour clock start: at a set time of day, or when I hit the limit?**

Neither. On paid Claude plans, the five-hour period of the session limit begins when you send your first message, and the limit resets in full five hours after that. Suppose your first message goes out at 9:00 and you reach the limit at noon: you can use Claude again at 14:00, when the reset happens. The time remaining appears under Current session in Settings > Usage. Paid plans also have weekly limits with their own reset schedule, and verified Ultra accounts don't have a five-hour limit at all.